AWS CloudTrail data events are the cloud provider logs used to audit Skills API requests on Claude Platform on AWS. The Skills API is the part of the Claude API that creates and manages Agent Skills and their versions. Turn the data events on to audit requests made to it on that platform.